After a custom chart page has been added to a hillclimb eval, two HTML files sit in the flow directory, and only one of them counts as the result. In the Claude API skill's report tooling, the hand-built file is a supplement. The deliverable is still the page that the builder generates, and approval of the grading in `build-eval` is still given there. That page is `report.html`.